**Q: I'm new to this. If I hand a file to the instrument-data-to-allotrope skill, what actually happens, step by step?**

The skill, from the bio-research plugin in Anthropic's anthropics/knowledge-work-plugins repository, lays out four steps.

1. Detect the instrument type from the file contents, either by auto-detection or from what you specify.
2. Parse the file, using the allotropy library for native parsing or a flexible fallback parser.
3. Generate the outputs: Allotrope Simple Model (ASM) JSON with the full semantic structure, a flattened CSV in 2D tabular format, and Python parser code for handoff to a data engineer.
4. Deliver the files together with a summary and usage instructions.